**Q: What happens when I set `disableDirectMcpSkills` to `false` in Claude Code, and is it safe?**

This managed key covers MCP servers other than claude.ai connectors. On Team and Enterprise plans, `false` allows their skills, except for servers locked out with `strictPluginOnlyCustomization` or when your organization isn't eligible. On other plans, `false` is the same as unset. On a cloud provider, it allows the skills in Claude Code v2.1.347 or later, and you should read the endpoint and compliance checks first.

```json
{
  "disableDirectMcpSkills": false
}
```

Anthropic doesn't scan these skills. They can contain instructions or code that cause Claude to take unintended actions, including through prompt injection, so choose `false` only if you trust the servers your members add.